**The `content-creation` Skill in Anthropic's Marketing Plugin**

Anthropic's GitHub repository anthropics/knowledge-work-plugins contains a marketing plugin, and one of that plugin's skills is `content-creation`, defined in the file marketing/skills/content-creation/SKILL.md. The skill supplies guidelines and frameworks for six kinds of marketing writing: blog posts, social media, email newsletters, landing pages, press releases and case studies.

The frontmatter, the block of metadata at the top of the file, states when the skill applies:

```yaml
---
name: content-creation
description: Draft marketing content across channels — blog posts, social media, email newsletters, landing pages, press releases, and case studies. Use when writing any marketing content, when you need channel-specific formatting, SEO-optimized copy, headline options, or calls to action.
user-invocable: false
---
```

The description covers any marketing writing, along with needs for channel formatting, copy tuned for search engines (SEO), headline options and calls to action (CTAs). The final field sets `user-invocable` to `false`.

Two templates show how the skill breaks a format into named parts. A press release opens with a factual, newsworthy headline under 80 characters and may add a subheadline for context. The dateline gives city, state and date. A lead paragraph of 2-3 sentences answers who, what, when, where and why, and the body paragraphs carry supporting details, quotes and context. The release closes with a boilerplate, meaning a standardized company description, and a media contact listing name, email and phone.

A case study takes its title from the pattern "[Customer] achieves [result] with [product]". A snapshot in a sidebar or callout box lists the customer name, industry, company size, product used and key result. The narrative then moves through the challenge, the solution and quantified results, followed by a customer quote and a CTA such as learning more, getting a demo or reading more case studies.